# Requirements specification: sandbox token writer

**Purpose.** This component keeps an agent's sandbox supplied with one customer's current OAuth access token under Linked billing, part of Claude Platform OAuth (a Beta Service, subject to change).

**R1, delivery.** The developer's back end sends every new token into the sandbox. The developer builds the channel that carries it.

**R2, identity.** The writer runs inside the sandbox as the agent's user.

**R3, freshness.** A token is written only if more than 30 seconds remain before its `expires_at`.

**R4, location and format.** The file is `<profile>.json` with mode `0600`, inside a `credentials` directory with mode `0700` under the config directory. It contains JSON with `type` (`"oauth_token"`), `access_token` and `expires_at`.

**R5, replacement.** The writer never edits the existing file. It fills a new `0600` file and renames that over the old one, so the agent can't read half a file.

This Python function meets R4 and R5. The caller checks R3.

```python
import json
import os
import tempfile
from pathlib import Path


def write_credentials_file(
    config_dir: Path, profile: str, token: str, expires_at: int
) -> None:
    """Run this in the sandbox, as the agent's user."""
    credentials_dir = config_dir / "credentials"
    credentials_dir.mkdir(mode=0o700, parents=True, exist_ok=True)
    body = {"type": "oauth_token", "access_token": token, "expires_at": expires_at}
    handle, temporary_path = tempfile.mkstemp(dir=credentials_dir)  # mode 0600
    with os.fdopen(handle, "w") as temporary_file:
        json.dump(body, temporary_file)
    os.replace(temporary_path, credentials_dir / f"{profile}.json")
```

**Reader behavior the design relies on.** The Anthropic SDK rereads the file during the final 2 minutes before `expires_at`, a window that is 30 seconds in Java. A client can also reread it after the earlier token draws a `401`, then send the request with the new token. The TypeScript and C# SDKs, used on their own, let that one request fail.